**Q: We built our Claude integration a while back, and our requirements file still pins a 0.x version of the `anthropic` package. Is there anything written for people moving up to v1, or do I just bump the number and hope?**

There is a guide for exactly this move. The Anthropic SDK for Python, the library published on PyPI as `anthropic` for calling the Claude API, has a v1 migration guide aimed at developers upgrading from a `0.x` release. You'll find it as `MIGRATION.md` in the anthropics/anthropic-sdk-python repository. Read it before changing your pinned version. Also confirm which interpreter your project runs on, because the SDK requires Python 3.10 or later.